A prebuilt self-hosted worker has two duties in Claude Managed Agents: it claims sessions from a self-hosted environment, and it runs the tool calls of those sessions. The feature belongs to self-hosted sandboxes, in which tool calls execute on your infrastructure while Claude runs on Anthropic's side. Prebuilt workers are included in the `ant` CLI and in three SDKs, namely the Python SDK, the TypeScript SDK and the Go SDK.